Each entry in `enforcement_actions`, the list of open restrictions and bans on a Claude Platform user profile, has fields to which Anthropic can add values. Three of them have a defined fallback for a value that your code doesn't recognize:

| Field | Treat an unknown value as |
| --- | --- |
| `enforcement_actions[].type` | `restriction` |
| `enforcement_actions[].reason` | `unspecified` |
| `enforcement_actions[].action` | `null` |